**Q: If a critical rule has a test written for it but that test is still pending, the Code Modernization plugin counts the rule as covered, right?**

It does not. In the proof produced by `modernize-verify`, part of the Code Modernization plugin for Claude Code, every critical business rule has to be backed by a test that ran. Each P0 rule (the critical ones) must be named by a test that executed and passed. When a rule is named only by a skipped or pending test, the proof lists it as "named, not run".

A related rule applies to test folders: one that holds no code of its own is listed as tooling and gets no verdict.